After a rebrand, a café owner's assistant must upload new artwork and clear out the old fonts, colors and jingles. He wants to know which housekeeping actions Claude has available.

The Orshot connector for Claude includes these account, upload, brand and cleanup tools:

```
orshot_auth_status
orshot_create_upload_url
orshot_confirm_upload
orshot_create_image_upload_url
orshot_confirm_image_upload
orshot_add_brand_color
orshot_discard_social_post
```

It also has delete tools:

```
orshot_delete_brand_audio
orshot_delete_brand_color
orshot_delete_brand_font
orshot_delete_brand_image
orshot_delete_brand_video
orshot_delete_dynamic_url
orshot_delete_template
orshot_delete_template_folder
orshot_delete_workflow
```

The five brand delete tools match the contents of Orshot's brand kit, which holds colors, fonts, images, videos and audio. The other four cover dynamic URLs, templates, template folders and workflows. The assistant can ask Claude to add the café's new brand color and to delete the outdated font, audio and templates from his Orshot workspace.